Right after enabling a new tool option, the developer of a bakery's wholesale-ordering agent sees a failed model request in the event feed and assumes the option is broken.

That conclusion is premature. The option is async tools in Claude Managed Agents (beta, header `managed-agents-2026-04-01`), and the error type on the session's stream is `model_request_failed_error`. Other failed model requests have this type too, so it doesn't single out async tools. With async tools, two additional causes need checking:

- **The Messages API refuses async tools for the thread's model or for the organization.** Interrupt the agent to end its open scripts. Then create a new session without async tools or, if the model is the cause, with a supported model.
- **The workspace doesn't allow the session's inference geography.** Allow it again, then send a message. The error's message doesn't name the geography.